A team deciding where to deploy may need the API itself to retry refused requests on a second model. That capability has two listed homes, the Claude API and Claude Models on Google Cloud (Anthropic managed), and it carries beta status on each of them. Because it is a beta, requests identify it with a dated header value, `server-side-fallback-2026-07-01`. The name of the Claude Platform feature behind that header is server-side fallback, and the retry it performs happens inside the same API call as the refused attempt.